Instructions added midway through a Claude API conversation still have to reach a model that can't take them as messages. The harness does this without touching what it has stored: it builds that model's request with whatever instructions and tools remain in force placed in top-level `system` and `tools`. Once the route returns to a model that accepts the message type, the complete history goes out again. If a request-pair diff flags the switch for this omission alone, it can be disregarded. The omitted items are the `role: "system"` messages.